`charts/tunnel`, `images/tunnel-gateway`, and `images/tunnel-client` are the three paths of the published MCP tunnel artifacts for Claude Enterprise. The first is the Helm chart, and the other two are the container images. All sit under `us-docker.pkg.dev/anthropic-public-registry`, and you refer to each one by appending `@` and its digest.

```
us-docker.pkg.dev/anthropic-public-registry/charts/tunnel@<chart-digest>
us-docker.pkg.dev/anthropic-public-registry/images/tunnel-gateway@<gateway-digest>
us-docker.pkg.dev/anthropic-public-registry/images/tunnel-client@<client-digest>
```